**`subkind: 'scheduled-trigger'` on `SDKMessageOrigin`**

`subkind: 'scheduled-trigger'` is an optional marker that version 0.3.214 of the Claude Agent SDK for TypeScript added to the `task-notification` member of `SDKMessageOrigin`:

```ts
subkind: 'scheduled-trigger'
```

It marks a delivery that is the fired prompt of a scheduled task configured by the user. Version 0.3.224 later added another value to the same member, `'peer-send-message'`, for notifications raised by a cross-session `SendMessage`.